**I inherited a Google Cloud project with no handover notes. How can I tell how far the previous person got with the Anthropic organization?**

Read the button on the Claude page in the Google Cloud console. For Claude Models on Google Cloud (Anthropic managed), its label tracks the state of the Anthropic organization:

| Button | Meaning |
| --- | --- |
| **Activate** | Clicking it begins the Anthropic setup flow. |
| **Finish Setup** | The organization exists, but setup is incomplete. An administrator has to finish the organization details form. |
| **Open Claude Console** | The organization is active. |

To see the button, open https://console.cloud.google.com/agent-platform/claude-platform, select the project, and select **Anthropic managed**.